A QA engineer named Pieter would like calls to a retired status endpoint to get a fixed reply. His first attempt printed only the word `ok`, with no status line or headers.

Claude Code's self-hosted Agent Proxy lets its request hook, the executable named `request`, respond itself by exiting with code 3. The proxy sends what the hook wrote on standard output to the session, byte for byte, as the whole response, then closes the connection. It adds nothing and checks only that the output isn't empty, so the hook must write a complete HTTP/1.1 response:

```sh
printf 'HTTP/1.1 200 OK\r\nContent-Length: 2\r\n\r\nok' || exit 1
exit 3
```

Exit 3 with no output produces a 503. The answer comes before any session is checked, so Pieter includes only what any client that can reach the proxy may see.